**AWS account choice for a bucket the EFS platform holds**

The AWS account for a platform-held bucket should be the account that makes the requests to Claude on Amazon Bedrock. This applies when the platform, rather than its end customer, holds the S3 bucket for Enterprise Frontier Safeguards (EFS), which keeps retained prompts and responses in customer-controlled storage. Placing the bucket in any other account carries a risk: the platform's transcripts can leave out its system prompt and tool definitions.